Suppose a coding agent's main loop gets steady prompt cache reads on the Claude API, yet its compaction step never does. The likely cause is that the compaction code assembles its own request. Caching matches the exact bytes at the start of the prompt, so one altered sentence in `system`, one missing entry in `tools` or a different `model` forfeits everything the main loop cached. Side calls of this kind are called forks, and a fork has to reuse the parent's exact prefix: those three values unchanged, with the compaction instruction placed at the end.